Priya, a firmware developer, keeps a symlink in her project that points to a pin-mapping header in a shared folder elsewhere on her disk. After updating Claude Code, she typed `@` and the link's name as usual, and the header's contents didn't come along with her prompt.

This matched a change in Claude Code 2.1.354, released December 21, 2026. An @-mention attaches a file to a prompt, and that release changed @-mentions to leave out some symlinks that lead outside the project. Priya's link was one of them.

The fix is a permission rule. She adds a `Read` allow rule for the file that the symlink leads to, meaning the real header in the shared folder and not the link inside her project. With that rule in place, the @-mention can attach the file.